An esports stats bot runs a cleanup pass over stored chat history that cuts any string longer than a few hundred characters. First questions work. Second questions, such as "and who won the rematch?", are rejected with a 400.

The cleanup damages `encrypted_content`, a field on each result from Claude's web search tool. The Messages API decrypts that field in later requests to restore the search results in Claude's context. If it is modified or missing, the request fails with a 400 validation error. The assistant's content blocks must go back exactly as received, as in this Python SDK call, where `saved_blocks` is the untouched `content` array of the earlier response:

```python
response = client.messages.create(
    model="claude-opus-5-6",
    max_tokens=4096,
    messages=[
        {"role": "user", "content": "Who won last night's final?"},
        {"role": "assistant", "content": saved_blocks},
        {"role": "user", "content": "And who won the rematch?"},
    ],
    tools=[{"type": "web_search_20250305", "name": "web_search"}],
)
```